**Self-check: true or false on Claude Fable 5.2**

Each statement below concerns Claude Fable 5.2, whose Claude API model ID is `claude-fable-5-2`. Decide on an answer, then read the explanation.

**1. "Setting `tool_choice` to type `tool` is a safe way to make Claude Fable 5.2 call a tool."**
False. That setting is forced tool use, and the request returns a 400 error.

**2. "Changing the type from `tool` to `any` fixes that error."**
False. Type `any` also counts as forced tool use. Claude Fable 5.2 returns a 400 error for both types.

**3. "A request to Claude Fable 5.2 should include `temperature` but skip `top_p` and `top_k`."**
False. All three are sampling parameters that should be omitted for this model. Certain values of them cause a 400 error.

**4. "An organization on Legacy ZDR can never use Claude Fable 5.2."**
False, though the exception is specific. Legacy ZDR stands for legacy zero data retention. The model requires data retention of 30 days and is unavailable under Legacy ZDR, except where Anthropic expressly authorizes it.

**5. "Code can look up what Claude Fable 5.2 supports without a person copying numbers from a table."**
True. The Models API lets a program query the model's limits and capabilities. A deployment script, for instance, can fetch them at startup.

**6. "A 400 error from Claude Fable 5.2 is a reason to inspect `tool_choice` and the sampling parameters."**
True. Forced tool use and some values of `temperature`, `top_p`, or `top_k` are both known causes of that status on this model, which makes those fields sensible places to look.